**Matching user profiles between an External Key and a Workspace**

On the Claude platform, only two arrangements are valid for an External Key and its Workspace: both carry the same user profile, or neither carries one. The Workspaces API looks at the state that a request would produce. If the key and the Workspace would end up with different user profiles, or only one of them would have a profile, the response is HTTP 400 with the error code `key_profile_mismatch`.